**After I answer all the commercial-legal plugin's playbook questions, can I get something to hand to the rest of my team?**

Yes, if you didn't upload a playbook of your own. At the end of Part 2, the cold-start-interview skill of the commercial-legal plugin in Anthropic's claude-for-legal repository offers to write your answers up as a standalone playbook document that you can share and maintain. It holds the same content captured for your practice profile, the plugin's record of how your team works, but is "formatted as a team-facing doc you can circulate or hand to a new hire." The offer is tied to the case where no playbook was uploaded.